A data scientist works on notebooks with Claude Code and changes permission modes during the day, depending on the task. He wants a rule that keeps file changes inside his project, and he wonders whether such a rule would still hold after he moves from one mode to another.

The rule he is looking for is the Claude Code setting `permissions.blockWritesOutsideWorkingDirectories`, and it applies in every permission mode. With the setting on, the Write, Edit, and NotebookEdit tools refuse paths outside his working directories whichever mode he has chosen, so switching modes does not lift the restriction on those three tools.

"Every permission mode" does not mean every way of writing a file. The setting leaves out shell commands, MCP tools, and hooks. It is available from Claude Code 2.1.314 onward.